**I'm new to this. If I need a bankruptcy check through InfoTrack in Claude, what tools does the plugin have for that?**

The InfoTrack plugin for Claude lists three bankruptcy tools:

```
bankruptcy_name_search
bankruptcy_extract_record
bankruptcy_mcp__get_bankruptcy_context
```

Their naming is not uniform. The name search and record extract tools start with a plain `bankruptcy_`, while the context tool starts with `bankruptcy_mcp__`, which ends in a double underscore. Bankruptcy checks are one of the search types that InfoTrack's Claude marketplace listing names among its real-time searches of official government and regulated registries, together with company records, property titles and security interests.